Pooled group budgets, shared monthly amounts that a group's members draw from, are in beta for Claude Enterprise plan organizations. They are set in Organization settings > Usage. Primary Owners and Owners can set them, as can custom roles whose Billing permission is set to "Can manage." One beta limitation concerns scope: the Billing permission applies across the whole organization, so a person who can edit one group's pooled budget can edit the pooled budget of every group.